Kwame registered his help-article search tool with Claude, saw a reply beginning with `Added`, and assumed he was done. Halfway through a session in another folder, Claude didn't have the search tools.

`Added` means only that Claude Code saved the command that starts the MCP server, without running it. That command must work wherever Claude Code runs it. At user scope, which covers all of Kwame's projects, it has to work from any folder, so it needs the full path to the server's file. At project scope, which shares the server with everyone who clones a repository, the path is relative and teammates start `claude` in the root folder.

To check the connection, he runs:

```bash
claude mcp list
```

It tries to connect to every MCP server and shows `✔ Connected` or `✘ Failed to connect`. A failure line doesn't say what went wrong, so Kwame runs the start command himself to see the real error.